**Making a hook block and explain itself**

When a Claude Code hook must raise a blocking error and let Claude see why, it writes its message to stderr and exits with code `2`, since that is the code whose stderr gets fed back to Claude.

```bash
echo '{"decision": "deny", "reason": "Sensitive file"}' >&2
exit 2
```

A successful run exits with `0` instead, which puts stdout in the transcript, while every remaining value counts as a non-blocking error. Anthropic's hook-development skill documents this convention under Exit Codes.